An agriculture agency has formed a new inspections unit, and its director wants the team managed separately from headquarters staff, with its own owners and settings. In Claude for Government that means a new organization, which a tenant administrator creates in the web portal's tenant view.

On **Organizations**, the administrator expands **Add organization**, completes the form, picks the billing account for the unit, and selects **Add**. Next, on **Seats**, the administrator gives the unit seats out of that billing account's pool and selects **Save**.

One task remains. Routing rules decide which organization people land in, and the inspections unit needs a rule of its own. The administrator adds it under **Sign-in routing** on **Identity and access** by choosing who it covers and the new organization, then selecting **Add rule**.